A failed fullscreen start changes how Claude Code chooses its renderer on that machine. Claude Code turns fullscreen rendering (a research preview) off and starts in the classic renderer. From then on it doesn't honor the saved `tui` setting, even one that names fullscreen. The `CLAUDE_CODE_NO_FLICKER` environment variable is still honored, so this command continues to request fullscreen:

```bash
CLAUDE_CODE_NO_FLICKER=1 claude
```